**Generated tokens alone understate an agent task's spend**

A developer who totals only what Claude generates misses part of each task's consumption. Tool results that the client adds to the history between requests must be counted too. The full per-task figure is therefore the sum of `usage.output_tokens` from all Messages API requests in the loop plus those tool-result tokens. Gathering it for a representative set of tasks, with no budget applied yet, shows the loop's current workload and replaces guesswork. That record is the basis for choosing `task_budget`, the beta loop-wide token allowance enabled by `task-budgets-2026-03-13`.